**Q: I heard Claude works with image sizes in multiples of 28. Should I pad my images to match, and use the padded size when converting coordinates?**

No to both. Claude pads every image itself, extending it on the bottom and right up to a multiple of 28 pixels, so you shouldn't add padding of your own.

Since the extra pixels go only on those two sides, the top-left origin stays where it was and the padding leaves coordinates unchanged. When converting back to an original image, divide by the resized size before padding, never by the padded size. For an image resized to 1456x819, the padded height is 840, but the divisor for y is still 819.